**Seeing tool calls that the API ran itself**

Some tool calls in Claude Code are executed by the API itself, which is the case for the advisor. Mods gained visibility into these on October 5, 2026, through version 2.1.290, with each call's id, name, input, start and end available. A mod finds them in the result of its `turn.step` hook, under the field `serverToolUses`.